Holding a freshly issued tunnel token, the developer of a chess-club pairing tool has two questions: which container receives it, and how that container finds the one that forwards requests to his server.

In the reference Docker Compose file for MCP tunnels on Claude Platform (research preview), both answers sit in the `cloudflared` service:

```yaml
cloudflared:
  command: tunnel --no-autoupdate run --url http://localhost:8080
  environment:
    - TUNNEL_TOKEN
  network_mode: "service:mcp-proxy"
```

The token goes in through the `TUNNEL_TOKEN` environment variable. The forwarding container is `mcp-proxy`, the proxy that maps subdomains to MCP servers. `network_mode: "service:mcp-proxy"` places `cloudflared` in the proxy's network namespace, which is why `http://localhost:8080` reaches the proxy. He leaves both lines as they are and, after programmatic setup has written the token to `data/`, starts everything:

```bash
export TUNNEL_TOKEN=$(sudo cat data/tunnel-token)
docker compose up -d
```